**I'm new to this. If I want to know why a number moved between two quarters, or how far we are from a goal, which part of the Alteryx plugin for Claude would handle that?**

Questions like those go to alteryx-insights, a skill in the Alteryx plugin listed in the Claude plugin marketplace on claude.com. It answers business data questions using the Alteryx One Insights toolset, which is powered by Alteryx Auto Insights.

The listing's examples of what it analyzes include totals, trends, changes between periods, goal variance and correlations. Your quarter-to-quarter question is a change between periods, and the gap between a result and its target is goal variance. Two similar names are involved here: Alteryx One Insights is the toolset that the skill uses, and Alteryx Auto Insights is what powers that toolset.